**`mcp__session_info__list_sessions` and `mcp__session_info__read_transcript`**

These two tool names control whether Claude reads a user's other chats and tasks in Claude Desktop on third-party (3P). An administrator adds them to `disabledBuiltinTools` in the configuration source that applies on the device:

```json
[
  "mcp__session_info__list_sessions",
  "mcp__session_info__read_transcript"
]
```

With both listed, the search of other sessions and the list of tasks are off for everyone. Either name turns off the search. Listing `mcp__session_info__read_transcript` also removes project chats, in which Claude starts a thread for each piece of work in a project.